Label information still reaches an AI security server when the file itself doesn't. In Inference hooks file checks (beta, Claude Enterprise only), turning **Send file content** off makes the file frame report `{"type": "not_sent", "reason": "not_enabled"}` in place of the file. The result of Anthropic's label lookup is included regardless, for example `type` `"found"` with a `"mip"` label (Microsoft Purview Information Protection) carrying `label_id` and `entra_tenant_id`. Neither object is ever omitted: they are `file.content` and `file.sensitivity_labels`.